Sofia added `example.corp` to the list of hosts that should skip the proxy, but Claude's sessions still send requests for `api.example.corp` through it.

The list is `NO_PROXY`, set in the `env` block of Claude Code managed settings (Claude Desktop 1.44121.1 or later). In Claude Desktop on 3P, the agent, which is the Claude Code engine that runs sessions, matches its hostname entries this way:

* A bare hostname matches that host exactly, so `example.corp` does not cover subdomains.
* A leading dot covers a domain and its subdomains: `.example.corp` matches both `example.corp` and `api.example.corp`.
* A `host:port` entry matches that host on that port only.

Adding the dot solves Sofia's problem:

```json
{
  "env": {
    "NO_PROXY": "localhost,127.0.0.1,::1,.example.corp"
  },
  "parentSettingsBehavior": "merge"
}
```

The `parentSettingsBehavior` key belongs in a device's first managed settings; in existing settings, she leaves it as it is.